**Q: Each of our departments runs its own claude.ai projects, and finance wants to know what each one spent. Can I get that from an API?**

Yes, if you're a Claude Enterprise organization. The Usage and Cost Analytics API can break usage and cost down by claude.ai project, by project tag, or by both together. A project tag is a label on a project, such as a cost code, so grouping by tag lets you track spend per department code even when a department has several projects. Grouping by both gives you each project's spend alongside its code. Reporting by project and project tag is in beta, and its beta header is `analytics-usage-cost-2026-08-24`.